**Q: My cache isn't getting hits on the Claude API. Should I just add more `cache_control` markers?**

Check the ordering of your prompt first, because it matters more than the markers. A `cache_control` marker sets a breakpoint, and the cache key for that breakpoint comes from the exact bytes of everything rendered up to it. When something volatile, such as a timestamp, appears early in the prompt, every marker placed after it gets a different key on each request. Adding more of them changes nothing.

With the ordering right, meaning stable content first and changing content last across `tools`, `system` and `messages`, most Claude API prompt caching works for free. With the ordering wrong, no number of `cache_control` markers will help. Design the code that builds the prompt around that constraint, then place the markers.